An intern adds a token counter to an internal documentation agent built with the TypeScript Claude Agent SDK. Claude writes several long paragraphs, yet the counter's output figure looks wrong, and three consecutive assistant messages report exactly the same number.

Nothing is broken. Claude Code builds each assistant message from the usage the API reported when the response began, at the `message_start` event, before the text was generated. The `output_tokens` value found at `message.message.usage` is therefore only a placeholder. A single API response can be split into several assistant messages, and each of them repeats that placeholder, which explains the identical numbers.

The intern should stop reading output counts from assistant messages and take them from the result message, where Claude Code puts the real count. Per-step input and cache token values are accurate once messages sharing an `id` are counted only once.